Users of Claude Desktop on third-party (3P) can lose data such as chats and memory on a resetting Windows virtual desktop even though a profile container is in place. This happens where their data is in a `Packages` folder and the container is FSLogix. The cause is what gets carried over between sign-ins: `%LOCALAPPDATA%\Claude-3p\` is preserved, while the `LocalCache` folder of the package is not among the data that FSLogix profile containers keep.